**Which injection setting should be my team's default?**

*I'm writing conventions for how we create environment-variable vault credentials in Claude Managed Agents. Header, body, or both?*

Start from header-only:

```json
"injection_location": { "header": true }
```

`injection_location` selects the parts of an outbound request where the sandbox's placeholder is replaced by the real secret. Most services read an API key from a request header, so this setting matches them and is the narrower configuration. The body is the broader exposure surface, because request bodies are often assembled from content the agent is working with.

Make an exception for APIs that read the key from a form or JSON field. With body injection off, those receive the literal placeholder and reject the request. On create, the snippet above leaves `body` as `false`.